The Figma plugin for Claude Code has a simple basic workflow: the user shares a Figma URL and asks Claude to implement the design. Its marketplace listing gives this example prompt, in which the bracketed text marks where the link to the design is pasted:

```
Implement this Figma design: [paste Figma URL]
```